`vscode://anthropic.claude-code/open` is the URL handler that the Claude Code VS Code extension registers for itself. Opening it brings up a Claude Code editor tab in VS Code rather than a terminal window. It is distinct from the `claude-cli://` deep link scheme, which starts Claude Code in a new terminal window.

```text
vscode://anthropic.claude-code/open
```